**In His Words: Ben Flusberg of Cox Automotive on Claude**

Ben Flusberg is identified as Chief Data Officer at Cox Automotive in Anthropic's case study of the automotive services and technology provider. His four statements there cover model quality, model choice, integration and method. Each is his own assessment.

**On model quality.** Flusberg said, "Claude consistently ranks among the most advanced generative AI models available, and continues to push innovation forward with each update."

**On choosing between models.** His team particularly valued Claude's model family approach, in which more than one model is on offer. He explained, "The flexibility of having Sonnet and Haiku models easily available via API in Amazon Bedrock lets us optimize for latency, cost, and accuracy based on each specific use case."

**On integration.** Cox Automotive had long been an AWS customer, and it found that accessing Claude models through Amazon Bedrock significantly streamlined its generative AI deployment. Flusberg's summary was, "Integrating Claude through our established technology infrastructure made everything easier."

**On method.** Flusberg named the company's guiding aim with the words "Driving value for our customers and for consumers is our North Star." He described two steps that follow from it: the company looks for ways to improve processes using data and AI, and then proves an idea out through rapid prototyping.